Directions the builder didn't write can reach Claude by two routes: a product feature that lets end customers supply them, or content such as a file, transcript, or web page that carries them unseen. An offering meant to be non-promptable, with limits its product enforces, has a guardrail for each route. Writing every instruction yourself covers the first, and protecting against hidden instructions covers the second. Together they are the two guardrails that limit instructions.